**`permissionPrompt:reportUnwanted` in Claude Code**

`permissionPrompt:reportUnwanted` is a Claude Code keybinding action that reports a permission prompt as unwanted. It works when the prompt shows the `report unwanted prompt` hint, and the prompt still waits for your answer after the report. The defaults are Ctrl+X R and Ctrl+X Ctrl+R. The action requires v2.1.335 or later, and the Ctrl+X Ctrl+R default requires v2.1.337 or later. Rebind it in the `PermissionPrompt` context of `keybindings.json`, using only letter keys, with Ctrl or Alt on the first key.